A Claude profile is a beta feature that is listed among the benefits of the Claude Pro plan. A Pro subscriber can create the profile, choose a username, and add artifacts they have made to it. One regional limit applies: public profiles aren't available in all regions.